**What goes above my struct before I hand it to Claude?**

*Beginner question. I want one struct for a tool's input and another for a structured reply with the Anthropic Rust SDK. Do they need different derives?*

The same line serves both. In the SDK's examples, a type passed to `Tool::for_type::<T>()` as tool input and a type passed to `parse::<T>()` for structured outputs each derive two traits:

```rust
#[derive(serde::Deserialize, schemars::JsonSchema)]
struct Order {
    product: String,
    price: f64,
}
```

`schemars` produces the JSON schema from the type, and `serde` handles deserialization. Add the crates along with the features they need:

```bash
cargo add anthropic schemars serde --features anthropic/schemars,serde/derive
```

That enables `schemars` on `anthropic` and `derive` on `serde`. The Rust SDK is in beta and needs Rust 1.94.1 or later.